The BoldTrail plugin for Claude supports day-to-day task and appointment work inside a user's BoldTrail account. It can create tasks, complete tasks and book appointments with contacts. It can also give the user a short, prioritized to-do list for their day. Each of these actions is performed as the signed-in BoldTrail user.